**A code generator gave me a Claude Managed Agents script that creates the agent, creates a session, and exits. It works. Why would a reviewer flag it?**

Because the script calls `agents.create()` every time it is invoked, which is an anti-pattern in Managed Agents (beta). It has three costs:

1. Orphaned agents accumulate, since each invocation leaves another one behind.
2. Each run pays the latency of the create call and gains nothing from it.
3. Versioning is defeated. An agent is meant to be a persisted config whose updates become immutable versions, which enables rollback and side-by-side A/B tests. None of that works with a fresh agent per run.

Create the agent once, persist its ID, and let each invocation load that ID and call `sessions.create()`.